**Allowing all hosts in a Claude Tag Bundle's network rule**

Letting requests through to any host takes an allow rule whose host list holds a single asterisk and nothing else. A list like `["*", "example.com"]` is not permitted, and a rule with the action `{"type": "block"}` cannot use the asterisk at all. In the Claude API's beta Update Bundle Domain endpoint for Claude Tag, where such rules are called Bundle Domains, this is written by setting `match.hosts` to `["*"]`.